**Computer use and visual layout bugs**

Computer use, which lets Claude take screenshots and operate a user interface, can detect bugs in where elements appear on screen. Claude Academy's QA example shows this with a React @-mention autocomplete component and three test cases. The first two passed. The third failed, and Claude's report listed Backspace Autocomplete Positioning as the failure: once backspace was pressed, the dropdown with "document.pdf" showed at the top of the page instead of in its correct position.